**Q: One of my tools only makes sense after another has run. Where does the single-agent-loop-kit want that ordering rule to live?**

A: Inside the tool. For tools built while folding a subagent into the main agent, Anthropic's single-agent-loop-kit advises putting preconditions in the tool that depends on them. If tool B needs tool A's result, B checks for that result and returns a message the agent can act on. This replaces relying on the agent to remember the order of operations. The kit's example of such a message is: "No return was created. The order was delivered 52 days ago and the window is 30 days." That reply tells the agent both what did not happen and why.